**Q: I'm new to this. People keep saying "semantic" and "lexical" search as though they're obviously different. What does each one actually do in a hybrid setup?**

They look for different kinds of match. As the Claude Academy course "Claude with Amazon Bedrock" describes hybrid search for RAG (retrieval-augmented generation), semantic search uses embeddings to find content that is conceptually related to the question. Lexical search uses classic text search to find exact keyword matches. For a question mentioning "INC-2023-Q4-011", the lexical side looks for chunks containing that literal ID, while the semantic side looks for chunks close in meaning. A hybrid pipeline runs the two in parallel and merges what they return.